**What `include_unset=true` adds to the preferences list**

`include_unset=true` widens the response of `GET /v1/compliance/organizations/{org_uuid}/user_preferences`, the Claude Compliance API's beta endpoint for Claude Enterprise organizations, to every current member. Unset values come back as `null`, and so do withheld instructions, which are instructions that the endpoint does not disclose for certain members. Without the parameter, a member is listed only after setting `conversation_preferences`, `cowork_global_instructions` or both, and only when those instructions are not withheld. The `user_ids[]` filter works on the default list and on the widened one, and it accepts up to 10 user IDs.